**Queued commands and vanishing shell state in Claude Managed Agents**

Several symptoms can turn up in a Claude Managed Agents cloud environment with async tools on. A command waits behind another. An environment variable set by one script is visible to a second, then later gone. The first two follow from a thread's scripts sharing a single `bash` shell, and the disappearance from that shell being able to restart at any time, so don't depend on carried-over variables or directories. Background processes have their own rules: an interrupt may not end them, a few minutes without sandbox calls may, and they never hold the session in `running`.